**Can Claude Code help with tests after a refactor?**

Yes, according to Anthropic. Its code modernization page lists "automated testing and validation" as one of the ways teams use Claude Code, and it names three capabilities. Claude Code can create unit tests for refactored code. It can identify missing test coverage, the parts of a codebase that existing tests don't exercise. It can also help write regression tests, which check that previously working behavior still works after changes. Anthropic's wording on that last item is "help write regression tests," describing assistance with the task.